**Q: I keep hitting `mcp_authentication_failed_error` with the Sentry triage quickstart on Managed Agents. What causes it?**

The likely cause depends on when the error appears. On the first run, the organization is probably rejecting the user-bound MCP OAuth token through SSO enforcement or a similar policy. The org-issued token it would accept needs the `Sentry-Bearer` scheme, which the vault cannot send; the quickstart README's "Known limitations" covers this case.

After runs that used to work, the token refresh failed because the grant was revoked or the upstream session lapsed. `mcp-oauth-validate` shows the failing step. Archive the credential and re-run setup:

```bash
ant beta:vaults:credentials archive --vault-id <vault-id> --credential-id <credential-id>
./agents/setup.sh
```